**`TryPickUser`, `Switch`, and `Match` on a C# `MessageParam` (Claude API SDK v13)**

`TryPickUser`, `TryPickAssistant`, `TryPickSystem`, `Switch`, and `Match` give you the role-specific class inside a `MessageParam` union in the C# `Anthropic` SDK v13 (API version `2026-10-21`). They matter for edits, because the union exposes `Role` and `Content` for reading only, so a `with` expression has to be applied to the role's class. For a simple check, `Role` holds a `MessageParamRole` (`BetaMessageParamRole` in beta):

```csharp
if (message.Role.Value() == MessageParamRole.Assistant) { }
```

`BetaMessageParam.Content` may be `null`, since `Content` is optional on `BetaSystemMessageParam`.